**Q: I'm reading older code that moved from Anthropic's Text Completions API to the Messages API. How did each one let you start Claude's reply for it?**

The technique is pre-filling: you write the opening of the response, and the model carries on from there. The Claude Cookbook guide "Retrieval augmented generation" (July 2, 2024, written for Claude 3-era models) describes both forms. In the Text Completions API, you pre-filled part of Claude's response by including that text in the prompt itself. In the Messages API, you gave the last input message the `assistant` role, and the response continued from that message's content. So a trailing `assistant` message in that code is the Messages API counterpart of partial reply text placed in a Text Completions prompt.